**Q: Final check before a dcf-model workbook ships?**

The `dcf-model` skill in Anthropic's financial-services repository tells Claude to recalculate the Discounted Cash Flow file before delivery with this command:

```
python recalc.py model.xlsx 30
```

All errors have to be fixed until the status comes back as "success". The requirement is zero formula errors, with #REF!, #DIV/0! and #VALUE! given as examples. Running `recalc.py` belongs to the Python/openpyxl path for standalone .xlsx files. When Claude works inside a live Excel session through Office JS, the skill says no separate recalculation step is needed because Excel calculates natively.